Priya builds revenue dashboards and has written a Claude Code helper agent that should pull numbers from her company's reporting server, `reports__v2`. She put `mcp__reports__v2` in the helper's tool list, yet the helper comes back saying it has no reporting tools at all.

The helper is a custom subagent, a specialized assistant defined in a file with YAML frontmatter, and its `tools` field decides which tools it may use. MCP server names that contain a double underscore need careful spelling there. The entry must be `mcp__`, then the server's whole name, then `__*`. Her version lacks the trailing `__*`, so it matches none of that server's tools. The corrected definition:

```yaml
---
name: revenue-analyst
description: Pulls figures from the reporting server
tools: Read, mcp__reports__v2__*
---
```

With `mcp__reports__v2__*` in place, the subagent receives every tool from `reports__v2`.